A generalist app can only stretch so far, or as Marshall Gould put it, "The more that you do, the less useful the app becomes." Gould is co-founder and CEO of Juno, an AI health assistant for chronic illness that runs on Claude. That limit is why Juno is heading toward an interface that changes for each condition, called generative UI: someone with POTS would see live blood pressure tied to energy, and someone with endometriosis would get a period-tracking section.